**Briefing: Fibtec Limited's ETL Integrator plugin for Claude Code**

ETL Integrator is a plugin for Claude Code. Its maker is Fibtec Limited, and it has a listing in the Claude plugin marketplace at claude.com/marketplace/plugins/etl-integrator, where it carries the label "Anthropic verified". The two company names play different parts on that listing: Fibtec Limited is credited as the company that made the plugin, while Anthropic's name appears in the verification label.

The marketplace description states the plugin's purpose in one sentence: "Generate ETL scripts, REST and GraphQL connectors and webhook handlers with Fibtec's ETL Integrator, from Claude Code." That sentence names these kinds of output:

- **ETL scripts.** ETL stands for extract, transform, load, the pattern of taking data out of one system, reshaping it and writing it into another.
- **REST and GraphQL connectors.** REST and GraphQL are two styles of web API, and a connector is code that talks to such an API.
- **Webhook handlers.** A webhook is a request that one system sends to another when an event occurs, and a handler is the code that receives it.

A second, shorter sentence in the description explains the mechanism: "Drives the etlgen command-line client." A command-line client is a program operated through typed commands. The user works from Claude Code, and the ETL Integrator plugin drives etlgen to generate the scripts, connectors and handlers.